**Authorizing an MCP server over SSH in Claude Code**

On an SSH connection, a Claude Code user who needs to complete OAuth for a configured MCP (Model Context Protocol) server can have the authorization URL printed in the terminal in place of a browser launch. For HTTP and SSE servers, the redirect URL is pasted back at the terminal prompt. This behavior comes from adding `--no-browser` to `claude mcp login <name>`, for example `claude mcp login sentry --no-browser`.